**`AddTelemetryDestinationWorkspace` and `RemoveTelemetryDestinationWorkspace`**

`AddTelemetryDestinationWorkspace` and `RemoveTelemetryDestinationWorkspace` are IAM actions on Claude Platform on AWS that share one route. The first authorizes `POST` and the second authorizes `DELETE`:

```text
/v1/organizations/telemetry_destinations/{id}/workspaces/{workspace_id}
```

Both apply to the workspace given by `{workspace_id}`. They work only when the telemetry destination has its **Workspaces** option set to **Selected**. A destination that keeps an **All except** list is edited with `UpdateAccountTelemetryDestination` instead.